**Q: I'm new to administering Claude Desktop. Our Claude organization's ID is already in `forceLoginOrgUUID`. Doesn't that cover Claude Console sign-ins too?**

No, your Claude organization's ID doesn't cover a Claude Console (API) organization. Each Console organization that you want to allow needs its own entry. Open **Settings > Organization** in Claude Console, copy the **Organization ID**, and add it to `forceLoginOrgUUID` in a JSON array alongside your Claude organization's ID:

```json
["<claude-organization-id>", "<console-organization-id>"]
```

Repeat this for every Console organization that you allow. The list alone refuses nothing. Claude Desktop 5.11492.0 or later refuses unlisted organizations only when `enforceConsoleSignInOrgList` is also `true` in the same managed profile.